**The Meeting SDK Unreal Preflight Runbook: Purpose and Opening Checks**

Anthropic's knowledge-work-plugins repository on GitHub includes a partner-built Zoom plugin for Claude, which helps with planning, building and debugging Zoom integrations. Inside that plugin, the file `skills/meeting-sdk/unreal/RUNBOOK.md` holds the Meeting SDK Unreal 5-Minute Preflight Runbook. Its opening instruction is "Use this before deep debugging." The runbook describes itself as an operational convention that is recommended, and it is not a required skill file. The entrypoint of the skill is `SKILL.md`.

The preflight begins with the integration surface, meaning the route by which the application reaches a Zoom meeting. A developer confirms that the project is a Meeting SDK embed path for Unreal and does not rely on a REST `join_url` only. The runbook advises choosing the default/full UI first and moving to a custom UI after joining and starting meetings has become stable. It adds that wrapper platforms, which it lists as Web, React Native and Electron, require extra runtime and bridge checks.

A later check covers the order of operations, which has four stages. The application first initializes the SDK and registers its event handlers. It then authenticates the SDK session or token. Third, it joins or starts the meeting or webinar, using credentials appropriate to the participant's role. Finally, it handles in-meeting events along with updates to network and media state.

One caution applies to every name a developer meets along the way. SDK and API names can drift by version, so the runbook asks that current names be validated against the docs or the raw-docs before release. The official documentation it points to includes https://developers.zoom.us/docs/meeting-sdk/unreal/, and one of the raw-docs paths it lists is `raw-docs/developers.zoom.us/docs/meeting-sdk/unreal/`.